"Migrating to API version 2026-10-21" is the title of Anthropic's guide for upgrading a Claude API integration to the newest version. Two versions came before `2026-10-21`: `2023-06-01`, and earlier still `2023-01-01`, which was the initial release. Anthropic recommends running on the latest version whenever possible, and the migration guide shows how to make that move from an older `anthropic-version` header value.